Lucia, a contracts partner, wants to see how her firm's stance on liability caps has varied across recent vendor engagements, which means looking into several client folders at once. In the regulatory-legal plugin from Anthropic's claude-for-legal repository, the matter-workspace skill allows this under two conditions. First, the `Cross-matter context:` flag in the practice-level CLAUDE.md must be `on`; its default is `off`. Second, she has to ask explicitly. The skill's own example of such a request is "compare our position on liability caps across the last five vendor matters."

Turning the flag on does not make every task read everything. A matter is one client engagement, and even with the flag `on`, a skill loads only the active matter by default. It reads files across matter folders only when the user asks for a cross-matter view, as Lucia does here.